An announcement lands in the inbox of Sofia, who looks after the desktop fleet at an architecture firm. It talks about "client-side checks" going away and "server-side checks" remaining, and she can't tell what either phrase means for her users. Her firm runs Claude Desktop on 3P with Google Cloud's Agent Platform, whose sessions are run by Claude Code. Claude Code has a built-in safety check that reviews Claude's actions in Auto mode when the model provider doesn't. In announcements about this change, "client-side checks" means that built-in safety check, and "server-side checks" means the provider's review.

The built-in safety check ends on February 16, 2027, at 10 AM Pacific Time (18:00 UTC), for all organizations. Sofia marks that moment as her deadline for confirming that the provider reviews actions for each model her users can select.